`core.hooksPath` is pointed at a runner-managed hooks directory when a Claude Code self-hosted runner (public beta on Team and Enterprise plans) starts with `--configure-git`. The directory's `commit-msg` and `prepare-commit-msg` hooks add a `Co-authored-by:` trailer for the session's creator to each commit. The email comes from `CCR_SESSION_ACCOUNT_EMAIL`, and the trailer is omitted when that variable is unset. One exception applies: if your image already sets `core.hooksPath` and the runner doesn't use Anthropic-managed git (the Anthropic git proxy), the runner keeps your value, skips installing the hooks, and prints a `[runner:git]` warning.